Rewriting earlier content between requests would alter the prefix that prompt caching matches against. Anthropic's approach to telling a Claude API agent the time only ever appends. The system prompt is untouched, old time values remain where they were written, and the sole addition before each request (the first one too) is a whole-second value at the tail of the latest `user` message. That appended value, formatted like `[elapsed 252s]`, is the elapsed-time clock.